An application with many users and one large set of instructions benefits from Claude API prompt caching across those users only if their prompts begin with the same bytes. Personalizing the front of the prompt breaks that. Tools come first in the rendered prompt, at position 0, so `tools=build_tools(user)` in Python leaves nothing shareable when the resulting set differs by user. Interpolating a user ID or session ID into the system prompt with an f-string likewise produces a per-user prefix.